**Auto mode with third-party providers in Claude Desktop**

Auto mode, the Code tab permission mode that skips routine prompts, also works when Claude Desktop uses a third-party provider such as Amazon Bedrock, Microsoft Foundry, or Google Cloud's Agent Platform (formerly Vertex AI). The supported models match the Anthropic API list: Claude Opus 4.6 or later, Sonnet 4.6 or later, Haiku 5.5, or a Fable model. Opus 4.6 and Sonnet 4.6 carry an extra condition on these providers, which is Claude Desktop v6.28899.2 or later. If **Auto** is grayed out with `Not available for the selected model` for either of them, check the Desktop version and update.